A mobile team creates a Skill on Claude Platform, and a data team in the same organization finds that its requests can't reach it. If the teams work in different workspaces, this is expected, since a request accesses nothing outside the workspace where it runs. Skills made through the Skills API are workspace-scoped resources. Files from the Files API and Message Batches from the Batch API fall into the same category.